"Always allow mailbox search" is a per-device switch in the Settings of Claude for Outlook that ends the approval prompts for mailbox search. The button of that name on the approval card turns on the same switch. It has a second effect: while it is on, Claude also reads the subject, sender, date, and a short preview of up to five emails that involve or mention one person. That person is the sender of the open message or, when the user sent it, its first recipient other than the user. Turning the switch off ends those lookups and brings the prompts back.